**Code review: a job that empties a Claude Tag Bundle's repository lists**

The change under review calls Update Bundle Repositories in the Claude Tag API (beta, Claude Enterprise organizations only). Its goal is to cut a Bundle off from GitHub, and it sends this JSON body:

```json
{"repositories": []}
```

**Comment 1: half of the job is missing.** A Bundle has a write access list (`repositories`) and a read-only list (`read_only_repositories`). An empty list or `null` clears a list, a list of entries replaces it, and a field left out changes nothing. Here the read-only list isn't sent, so it isn't cleared. Send both:

```json
{"repositories": [], "read_only_repositories": []}
```

**Comment 2: use each client's empty list when porting this.** That is `[]` in general, `[]string{}` in Go and `List.of()` in Java. The CLI equivalents are `--repository '[]'` and `--read-only-repository '[]'`.

**Comment 3: the log message "all access revoked" overstates the result.** Running sessions get the update with a delay, and whatever a session already copied from a repository stays with it. Other Bundles count too. A session can write to a repository when any one of its Bundles grants write access, even if another grants read-only access. Bundles that Claude Tag manages, such as a channel's own Bundle, are included.

**Comment 4: some access never shows in the lists.** Access to a personal account's repositories is one example. Unlisted access remains in the Bundle after both lists are cleared and has to be changed in claude.ai. The API offers a single exception: adding `owner/*` drops access to repositories in that GitHub organization that the GitHub App no longer reaches.